A researcher named Helen spends whole days in one Claude Code session, feeding a large codebase to a model with a 1M-token context. When the conversation grew huge, the compaction meant to rescue it sometimes timed out after ten minutes. She began starting fresh sessions early to stay clear of trouble.

Auto-compact, the Claude Code feature that compacts a conversation automatically as its context fills, was improved for 1M-context models in version 2.1.260 (September 3, 2026). Two things changed. Opus and Fable sessions on those models compact shortly before the 1M-token limit. Recovery compaction on very large contexts also no longer times out at 10 minutes.

Claude Fable 5.1 (`claude-fable-5-1`) is one model with a 1M context. Helen's step is to update and confirm with `claude --version` that she is on 2.1.260 or later.